**Nudging an agent while keeping the cache and thinking intact**

An agent loop on the Claude API can send temporary reminders while the prompt cache continues to match and later thinking blocks remain valid. It achieves this by deleting nothing: every reminder is left where it was appended in `messages`. The instruction still ends at the next user message, because the entry carries `"clear_at": "next_user_message"`. Such entries are turn-scoped system messages, which the beta pattern for reminding a quiet agent relies on.